# How to show session cost and elapsed time in the Claude Code status line with Bash

The status line is a bar at the bottom of Claude Code that runs a shell script you configure. Claude Code sends JSON session data to the script on stdin and displays whatever the script prints. To watch spending and time, read two fields from that JSON: `cost.total_cost_usd` and `cost.total_duration_ms`.

1. Save this script as `~/.claude/statusline.sh`. It uses `jq` to parse JSON.

```bash
#!/bin/bash
input=$(cat)

MODEL=$(echo "$input" | jq -r '.model.display_name')
COST=$(echo "$input" | jq -r '.cost.total_cost_usd // 0')
DURATION_MS=$(echo "$input" | jq -r '.cost.total_duration_ms // 0')

COST_FMT=$(printf '$%.2f' "$COST")
DURATION_SEC=$((DURATION_MS / 1000))
MINS=$((DURATION_SEC / 60))
SECS=$((DURATION_SEC % 60))

echo "[$MODEL] 💰 $COST_FMT | ⏱️ ${MINS}m ${SECS}s"
```

2. Make it executable with `chmod +x ~/.claude/statusline.sh`.

3. Add a `statusLine` field to `~/.claude/settings.json`:

```json
{
  "statusLine": {
    "type": "command",
    "command": "~/.claude/statusline.sh"
  }
}
```

The first statement, `input=$(cat)`, captures all of stdin so that several `jq` calls can query it. Each `// 0` substitutes zero when a value is null. The current model's name comes from `model.display_name` and appears in square brackets at the start of the row.

The cost field holds US dollars, and `printf '$%.2f' "$COST"` formats it as currency with two decimal places. Treat the figure as an estimate of the session's cost.

The duration field holds milliseconds, which the script converts in two steps. Dividing by 1000 gives seconds. Dividing those seconds by 60 gives minutes, and modulo 60 gives the seconds left over, so 125000 milliseconds prints as `2m 5s`.